A marketing agency keeps one workspace per client, and its nightly job logs only "update failed" when a throttle change is refused. The status codes from the Set Workspace Rate Limits endpoint, part of Claude Platform's Rate Limits API, would make that log useful. The endpoint is `POST /v1/organizations/workspaces/{workspace_id}/rate_limits/{rate_limit_id}`.

A 400 error means the request is invalid or the workspace is archived. A former client's archived workspace therefore produces 400, not 404, even with a well-formed body.

A 404 error means either that the workspace isn't found or that `rate_limit_id` names a group the workspace can't use. To check the second case, the job can call the workspace list endpoint with `include_inherited=true`, which returns the groups that limits can be set for. Admin API credentials are required, and setting limits isn't offered on Claude Platform on AWS.